Mei works through a very large legacy codebase in long Claude Code sessions. A colleague told her to add a suffix to the model's short name to get more room for context. She tried it and noticed no change.

The suffix forms two model aliases. `sonnet[1m]` uses Sonnet with a 1 million token context window when the `sonnet` alias resolves to Sonnet 4.6. `opus[1m]` uses Opus with a 1 million token context window for long sessions.

Each alias has no effect on newer models, because those already have a native 1M window. `sonnet[1m]` does nothing extra when `sonnet` resolves to Sonnet 5 or later, and `opus[1m]` does nothing extra when `opus` resolves to Opus 4.7 or later. Mei is on the Anthropic API, where `opus` gives Opus 5.6, so plain `opus` already provides the 1M window.